# Reference matrix: linked organizations and the Platform Zero Data Retention terms

A company that offers zero data retention (ZDR) to its customers on Claude Platform may run several organizations linked in the Verification Portal. It accepts the **Platform Zero Data Retention terms** once, in a linked organization on the Claude API. Two separate questions then apply to each of the others.

## Is the organization covered?

| Linked organization | Covered by the one acceptance? |
| --- | --- |
| Set to **Customer use**, not HIPAA-ready | Yes |
| HIPAA-ready | No |
| Not set to **Customer use** | No |

For an organization on a cloud platform, have your Anthropic account team check the **Customer use** setting, since coverage depends on it.

## Must the person accepting be its admin?

| Where the linked organization runs | Admin role required? |
| --- | --- |
| Claude Platform on AWS | No |
| Claude Models on Google Cloud (Anthropic managed) | No |
| Microsoft Foundry | No |
| Any other linked organization, including those on the Claude API | Yes |

## Reading the tables together

The admin exception concerns who may accept. It doesn't relax the coverage conditions. A linked organization on Microsoft Foundry, for example, doesn't need the accepting person to be its admin, yet it's covered only if it's set to **Customer use** and isn't HIPAA-ready.

The Google Cloud exception names the Anthropic managed offering. Claude Models on Google Cloud (Google managed) isn't among the three exceptions.

Timing carries a risk: accepting too early can give ZDR to end customers who aren't eligible, so study how to separate eligible traffic before anyone accepts.